Off-channel communications, in the SEC compliance checklist of Anthropic's Claude for Financial Advisors plugin, are business communications sent by personal text, WhatsApp or personal email that the firm's archive does not capture. The checklist, a July 2026 snapshot, calls them a major SEC enforcement focus and cites a multi-billion-dollar sweep across broker-dealers and registered investment advisers (RIAs). It says all business communications must occur on approved, archived channels.